**Q: I'm trying to hook our OAuth server up to Claude Tag. What goes in the two address fields?**

You need to be an organization Owner or an admin with full Claude Tag management permission. On the **Federated agent access** page, go to **Authorization servers** and click **Connect an authorization server**.

* **Token endpoint**: the full address starting with `https://`, for example `https://auth.example.com/oauth2/token`.
* **Issuer URL**: your server's issuer identifier, the `iss` value it uses, such as `https://auth.example.com`. It must be an HTTPS URL on the same host as the token endpoint, and it becomes the audience of the identity token Claude sends.

Leave **Issuer URL** empty only if your server requires the token endpoint URL as the audience. The card's **Audience** row shows which value will be sent.